Message content in the Claude Messages API can be written as a single string, or it can be written as an array of content blocks. Each block in such an array is a `ContentBlockParam`, itself a union that includes `TextBlockParam`, `ImageBlockParam` and `DocumentBlockParam` among its members. The type that admits either the string or the array is called `MessageContentParam`.

```
ContentBlockParam = TextBlockParam or ImageBlockParam or DocumentBlockParam or 13 more
MessageContentParam = string or array of ContentBlockParam
```